Every new Claude project at a film equipment rental company must be given a "branch" label, yet the weekly overview now lists a dozen projects with none. Staff insist that claude.ai never let them clear the field. The developer then remembers a tidy-up script that ran on Friday.

The staff are right. When an organization requires a tag key on newly created projects, people in claude.ai can change its value but can't remove it. An Admin API key with the project tag scopes isn't bound by that rule, so a script using the Claude Admin API's project tag endpoints (beta, header `ce-project-tags-2026-10-09`) can remove the value through `POST /projects/{claude_project_id}/tags`.

The API also doesn't report which tag keys are required, so the script can't look this up. The developer should get the required names from an organization owner and keep a do-not-remove list in the script's configuration.